**Q: I was about to add my system prompt as the first entry in `messages`. Is that where Claude's persona instructions go?**

Put it in the `system` parameter instead. In a Claude API `messages.create` call, the system prompt sits at the top level of the request, next to `model`, `max_tokens` and `messages`. The objects inside `messages` take the `user` or `assistant` role.

The system prompt shapes Claude's persona and behavior, and you simply state what you want. This TypeScript request, where `buggyCode` is a string of code, asks for a terse reviewer rather than a chatty one:

```typescript
const response = await client.messages.create({
  model: "claude-sonnet-5",
  max_tokens: 2048,
  system: "You are a terse senior code reviewer. Give feedback in one paragraph.",
  messages: [
    { role: "user", content: `Review this code:\n${buggyCode}` },
  ],
});
```